A presentation specialist at an advisory firm receives raw values such as 18.47 and 9.688 and has to decide how many digits belong on each slide.

Typical conventions appear in `calculation-standards.md`, within the pitch-deck skill of Anthropic's Pitch Agent plugin (anthropics/financial-services). The file says to adjust them to the magnitude of the values and the template style. Market sizes of $10bn or more go to the nearest $1bn, so 18.47 becomes $18bn. Smaller markets go to the nearest $0.5bn or $0.1bn. Size ranges match the precision of their sources. A compound annual growth rate (CAGR) rounds to a whole percent or 0.5%, turning 16.4% into 16% or 16.5%. Market share goes to the nearest 5% or matches its source document. Revenue in $m takes one decimal (18.47 → $18.5m), and so do valuation multiples (9.688 → 9.7x).